`limited` cloud sandboxes in Claude Managed Agents (beta) reject three Claude API operations whichever organization owns the key: adding a file to a session, rotating a repository's token, and redeeming a fallback credit, which some Messages API requests do. The status code is 400 when the key comes from the session's organization. With another organization's key, the call can return 400 or 403. Sandboxes receive these errors in stages from December 14, 2026.